**I keep seeing a plugin `name` in two files, `marketplace.json` and `plugin.json`. Which one does Claude Code actually use?**

Both, in different places. The `name` in the marketplace's plugin entry is the entry name. It forms the install id `<entry-name>@<marketplace>`, which users type to install, which `claude plugin list` shows, and which Claude Code writes as the key under `enabledPlugins` in their settings file.

The `name` in the plugin's own `plugin.json` is the manifest name. It is the prefix on the plugin's skills, as in `/my-first-plugin:hello`, and it is what `claude plugin details` takes.

```bash
claude plugin install my-first-plugin@my-marketplace   # entry name
claude plugin details my-first-plugin                  # manifest name
```

Keep the two names the same.